# Where to Look in Claude Code on the Web: A Decision Guide for Version 2.1.334

Claude Code 2.1.334 put more information on screen in Claude Code on the web. Each situation below points to the place that now holds the answer.

**If a cloud scheduled task seems to have gone wrong,** start with the scheduled task list. It can say that the last run failed, didn't run or needs input. For a failed run, go on to History, which can give the reason.

**If a task should run on a different pattern,** look at the frequency menu when creating it in the New scheduled task dialog. Pick One-time for a single run, or Custom for a cron schedule.

**If you need to know where a self-hosted session is running,** type `/status` in the session. The output includes names and IDs for both the environment and the machine, with a copy button beside each ID.

**If you suspect that self-hosted runners are out of date,** check the environment's admin details. A warning appears there when some runners are too old for a model, and it states which model and the minimum Claude Code version.

**If you are choosing a default environment,** open the Default environment list in admin settings, where entries are grouped under the headings Anthropic-hosted and Self-hosted.

**If a cloud session spans several repositories,** use the Changes pane. It names the repository and lets you switch it. Diff comments now usually let Claude know which repository is meant.